**Q: I turn thinking off on Claude Opus 5 to save tokens. Can I do that on Claude Fable 5.2 if I keep the effort low enough?**

No effort level allows it. Claude Opus 5 accepts `thinking: {type: "disabled"}` when effort is `high` or lower, but on Claude Fable 5.2 that setting produces a 400 error whichever effort you choose. Adaptive thinking, where the model determines when and how much to think, is always on for `claude-fable-5-2`.

Delete the disabling field from your Messages API requests. To hold down token spend, use lower levels of the effort parameter, which controls how deeply the model thinks. Claude Fable 5.2 supports all five effort levels and defaults to `high`.